# The `speed` parameter in a Message Batch request

`speed` is an optional parameter in the `params` of a Claude Message Batch request that sets the inference speed mode. It accepts `"standard"` or `"fast"`, and `"fast"` enables high output-tokens-per-second inference. Some models require the `fast-mode-2026-02-01` beta header when `speed` is `"fast"`, so the header requirement depends on the model in the request.

```json
"speed": "fast"
```